A cell culture technician labels each tube with an ID, a readable name, a batch and a note on whether it is a control. When the instrument output is converted, she wants those labels kept together and separate from the machine's settings.

For the Allotrope Simple Model (ASM), the Field Classification Guide in the instrument-data-to-allotrope skill of Anthropic's bio-research plugin says that a value identifying or describing what was measured, not how, goes in `sample-document`.

Her tube ID maps to `sample-identifier` (for example "LIMS-001234"), and the readable name maps to `written-name` ("CHO Cell Culture Day 5"). Whether the tube is a control is recorded in `sample-role-type`, with values such as "unknown sample role" or "control sample role". The batch goes in `batch-identifier` ("Batch-2024-001"), free text in `description` ("Protein expression sample"), and a well position such as "B3" in `location-identifier`.